**When replies run longer than anyone reads**

Text that nobody reads still delays a Claude API response. Describing the exact form of the reply, preferably with a sample, keeps the model from over-narrating its way to the answer. For a claim decision, append "Respond in exactly two lines and nothing else:" and the two-line format to the system prompt. The latency cookbook calls this lever prompting for shorter answers. The Python below sends `shaped` as the system prompt, built from the base prompt `MEMO_SYSTEM` and the format string `TWO_LINES`.

```python
instruction = f"Respond in exactly two lines and nothing else:\n{TWO_LINES}"
shaped = f"{MEMO_SYSTEM}\n\n{instruction}"
```